A product manager named Tomás wants Claude to create Asana tasks from his team's channel. He assumes he will have to hand over his own Asana login, and he worries about what happens to the setup when he moves to another team next quarter.

He does not need to share it. With the Asana connector in Claude Tag, Claude connects to Asana with its own credential, not a person's. The credential is a personal access token created from a dedicated Asana seat for Claude, with access to only the projects and teams Claude needs. An admin pastes that token into the **Claude's personal access token** field when adding the connector under **Organization settings > Claude Tag > Claude's connectors**. Tomás's own Asana account plays no part in the connection, and Claude can file tasks and pull project status in any channel where the connector is on.